`user.tool_result` and `agent.tool_result` are both event types that can report the result of a built-in tool call in a Claude Managed Agents session on Amazon Bedrock (beta). Either one may appear on the session event stream, `GET /anthropic/v1/sessions/{session_id}/events/stream`. A client reading that stream therefore needs handling for the two types.